**Q: Which LSEG tool finds the cheapest-to-deliver bond for a futures contract?**

Use `bond_future_price`, one of the tools on LSEG's LFA MCP Server. It calculates pricing and analytics for bond futures, and cheapest-to-deliver identification is among its outputs. The tool also returns the future's fair value, the delivery basket, conversion factors and the contract DV01. In the LSEG Financial Analytics Plugin, found in Anthropic's anthropics/financial-services repository, it sits in the Bond Pricing category, whose placeholder is `~~bond-pricing`. The other tool in that category is `bond_price`, which handles the pricing of bonds themselves.